**Matching outside tool calls to their results**

Nkechi's agent uses tools from two MCP servers, one for a ticket tracker and one for a calendar. Her activity log pairs each request with whichever result comes next in time, and the pairs sometimes get crossed.

Claude Managed Agents (beta) provides an exact link. When the agent invokes a tool provided by an MCP server, the session emits `agent.mcp_tool_use`. That event includes `mcp_server_name` (the server providing the tool), `name` (the MCP tool used), `input`, and an optional `evaluated_permission`. The outcome is recorded as `agent.mcp_tool_result`, and its `mcp_tool_use_id` equals the `id` of the `agent.mcp_tool_use` event it corresponds to.

```
GET /v1/sessions/{session_id}/events?types[]=agent.mcp_tool_use&types[]=agent.mcp_tool_result
```

Nkechi should index the use events by `id`, join results on `mcp_tool_use_id`, and label each row with `mcp_server_name`.